**`CallToolResult` and its `content` list**

`CallToolResult` is what `callTool` returns in the Model Context Protocol (MCP) Kotlin SDK. Its `content` is a list of blocks of different types, so code narrows to `TextContent` before reading `.text`. The example Kotlin client, on protocol version 2025-11-25, filters for those blocks and joins their text with newlines. Only text is forwarded to Claude, because MCP and Anthropic block shapes differ and other kinds of blocks need converting.

```kotlin
// result is the CallToolResult returned by mcp.callTool
result.content.filterIsInstance<TextContent>().joinToString("\n") { it.text }
```